Trial and error has been the method so far for a Go developer at a parcel-locker company: add a field to the agent-creation request, send it, read the response, repeat. He would rather see the request's fields in his editor.

The SDK offers that. The Claude Managed Agents resources on Amazon Bedrock (beta), which are agents, sessions and memory stores, come with parameter types of their own, and those types show the fields of each request. For creating an agent the type is `BedrockAgentCreateParams`, with these language-specific names:

- Go: `anthropic.BetaBedrockAgentNewParams`
- C#: `Anthropic.Models.Beta.Bedrock.Agents.BedrockAgentCreateParams`
- Java: `com.anthropic.models.beta.bedrock.agents.BedrockAgentCreateParams`

He opens `anthropic.BetaBedrockAgentNewParams` and fills in its fields. In Go these include `Model`, for the inference profile ID, and `ExecutionIdentity`, which Amazon Bedrock requires.